The Search and reference chats toggle decides whether Claude may search a user's past chats. It sits in Settings > Your Claude, or in Settings > Memory in the older Settings layout, and switching it off stops Claude from searching previous conversations. The toggle reaches beyond ordinary chats: it also governs whether Claude Duet, a research preview for Pro, Max, and Ultra plans, can search past chats.